# Declarative resource management on the Claude API

In a declarative workflow, a developer writes down what a resource should look like and lets a tool create or update it to match. The `ant` CLI offers this for the Claude API through `ant apply`, available from version 1.30.0. Six kinds of resource can be declared: agents, environments, skills, memory stores, deployments and vaults. The declarations are ordinary files in a repository, so altering an agent's prompt goes through the same code review as altering a function.

## The smallest declaration

```markdown
---
name: Summarizer
model: claude-opus-5-6
---

You are a helpful assistant that writes concise summaries.
```

Saved as `agents/summarizer.md`, this file defines an agent. The directory tells `ant apply` what kind of resource it is reading, and the text after the frontmatter is sent as the `system` prompt.

## From one file to many

Larger projects give each kind a directory: `agents/`, `environments/`, `memory_stores/`, `deployments/`, `vaults/` (CLI 1.34.0 or later) and, conventionally, `skills/`. The argument to the command sets its scope:

```bash
ant apply agents/summarizer.md   # one file
ant apply .                      # the whole directory
```

After the second form, the lockfile `claude-lock.json` holds an entry for every file in the project.

## Connecting resources

IDs don't exist until resources are created, so files refer to one another by relative path wherever the API would expect an ID. In a deployment, `agent: ../agents/reviewer.md` is transmitted as `{type: agent, id, version}`, while `environment_id: ../environments/cloud.yaml` is transmitted as that environment's ID. The author doesn't sequence the work, because `ant apply` creates resources in dependency order and fills in each real ID.